Sending a draft in Zoom Mail is mapped to a separate OAuth scope from creating it: `email:write:send_draft` for the send and `email:write:draft` for the creation. Editing an existing draft comes under `email:update:draft` and removing it under `email:delete:draft`. Reading is divided between `email:read:draft` for a single draft and `email:read:list_drafts` for the draft folder. An `:admin` counterpart is given for every one. The list comes from the Drafts table in `granular-scopes.md`, the Zoom plugin's granular scopes reference in Anthropic's knowledge-work-plugins repository.